**Doubled backslashes in Windows directory paths for Claude Desktop**

Two backslashes stand between folder names when a Windows user lists directories for the Filesystem Server, a local MCP (Model Context Protocol) server for Claude Desktop. The Desktop and Downloads folders appear in the server's `args` array like this, with `username` changed to the real computer username:

```json
"args": [
  "-y",
  "@modelcontextprotocol/server-filesystem@2.4.1",
  "C:\\Users\\username\\Desktop",
  "C:\\Users\\username\\Downloads"
]
```

The array belongs to the `filesystem` entry under `mcpServers` in Claude Desktop's configuration file, `claude_desktop_config.json`.